**Q: A colleague may have started our Enterprise Frontier Safeguards application before going on leave. How can I tell, and what do I do next?**

Look at the **Enterprise Frontier Safeguards** card in Anthropic's Verification Portal. This applies to the beta on Claude Models on Google Cloud (Anthropic managed).

- **View** on the card means your company already applied. Open the application's page, and if it shows **Finish setup**, click it to reach the terms. If that button is absent, wait for the decision.
- **Apply** on the card means your company still needs to apply for Enterprise Frontier Safeguards.

If the portal won't open for you, or neither case explains why your organization has no access, ask your Anthropic account team or contact Anthropic support.